A "How to Use This System" overview is a simple extra document that Claude Academy suggests adding to a volunteer management system built with Claude. Its job is to orient staff to which materials to use and when. The core documents Claude creates are already detailed enough for staff new to volunteer management to implement: the onboarding guide goes step by step, the templates include customization instructions, and the Excel system uses clear labels and notes.